The evaluation README of the claude-cookbooks summarization guide, published by Anthropic, opens with cautions about its Promptfoo suite. It warns that running the full eval suite may require higher than normal rate limits and suggests that users consider running only a subset of tests in Promptfoo. It also says that not every test will pass out of the box, explaining: "we've designed the evaluation to be moderately challenging."